**Memory changes from a single Claude Managed Agents session: visible anywhere in the Console?**

Yes. Open the session in the Console session viewer (**Managed Agents** -> **Sessions**, Developers and Admins only), press `d` for the Inspector side panel, and pick the **Resources** tab. It lists the session's memory stores along with the per-session memory changes.

The same tab collects the other things attached to or produced by the session:

- mounted files
- repos
- files in `/mnt/session/outputs`
- skills under `/workspace/skills`

So if the agent both edited a memory store and wrote a file to `/mnt/session/outputs`, you can check the two in one place without writing code.